Because digests, morning briefs and triage summaries quote email subjects and snippets, they can move a sign-in code from a mailbox into a chat transcript, saved file or Slack channel, and a one-time code in a shared channel opens the way to account takeover. To prevent this, one-time passwords, verification and security codes, password-reset links, magic sign-in links, API keys and tokens, and multi-factor prompts must all stay in the inbox. Anthropic's Small Business plugin states the rule in Trap 3 of its Gmail inbox traps guide.